**Q: I'm adding a second cluster to our Claude Enterprise MCP tunnel with the Helm chart. Fine to leave the replica settings at their defaults?**

Not if both clusters are on the default. The Helm value `gateway.replicaCount` is 2 unless you change it, and each pod counts as one tunnel client. Two clusters at the default make four clients, while all installs of a tunnel may total three at most.

Pick a `gateway.replicaCount` for each cluster so that the sum, including one for any Docker Compose host, stays at three or below. For example, keep 2 in the existing cluster and use 1 in the new one. If your plan changes the count of a cluster that is already running, apply that change there as well.